**Why `active` doesn't prove an EFS attach is working**

Seeing your bucket marked `active`, or fetching the workspace and finding the bucket in its settings, doesn't establish that Sealed Safety Data now flows to your customer-owned storage in the Enterprise Frontier Safeguards (EFS) beta. A shared bucket needs extra care: if a different workspace already writes to it, fresh objects prove nothing about the new attach, and your Anthropic account team should be consulted ahead of real traffic. In the other case, the evidence is in the bucket itself, as new objects under `slab/` or `safeguards-data/slab/`.